An integration can define a graded goal in Claude Managed Agents (beta) and then send nothing further. The agent in such an outcome-oriented session, where a grader checks the deliverable against a rubric, iterates on its own until it either succeeds or exhausts its iterations. A developer who notices something worth redirecting partway through still has a channel for it. The event that directs the agent's work during the run is `user.message`, and using it is a choice, not a requirement.